**`--dry-run=client -o yaml | kubectl apply -f -` in certificate renewal**

This suffix is the one change to the creation step when renewing the 825-day egress gateway certificate of self-hosted Claude Managed Agents on Kubernetes. With no session running, repeat the whole step that creates the certificate authority and gateway key, ending each of its four `kubectl create` lines with the suffix:

```bash
kubectl -n cma create secret tls cma-egress-ca --cert=egress-ca.crt --key=egress-ca.key --dry-run=client -o yaml | kubectl apply -f -
```

Both the authority and the key are made again, so the deleted `egress-ca.key` isn't required. Restart the servers and the gateway afterward.